# Worked example: checking a local dev server from Claude Code

A developer has an app running at `http://localhost:3000` and asks Claude Code to look at the home page it serves.

Suppose Claude calls WebFetch, the Claude Code tool that fetches a URL. The call comes back with this message:

```text
WebFetch cannot fetch localhost or other hostnames without a dot. To reach a local server, use Bash with curl instead.
```

The message says nothing about whether the server is healthy, because no request went out. WebFetch rejects a URL whose hostname has no dot before it makes any request. The name `localhost` has no dot, and neither does a bare intranet name, so `http://wiki/` gets the same refusal.

The working route is `curl`, run through the Bash tool, which can reach local and intranet servers:

```bash
curl http://localhost:3000
```

The intranet wiki is reached the same way:

```bash
curl http://wiki/
```

In most cases the developer has nothing to do, since the refusal itself points Claude at `curl`.

A colleague who tries the same request on an older installation may see different text. Before Claude Code v2.1.268, WebFetch reported these URLs with a generic `Invalid URL` error. On such a version, `Invalid URL` for `http://localhost:3000` is how the dotless hostname was reported.